An infrastructure engineer is bringing plugin validation into his company's CI. Some plugins live on a git host of the company's own, one is slow to clone, and npm packages come through an internal mirror.

Three inputs of the `validate-plugins` action in anthropics/claude-plugins-community match these needs. The first, `allowed-hosts`, is the SSRF allowlist for clone hosts, which is the list a URL's host is checked against before any clone. It defaults to `github.com gitlab.com bitbucket.org`, so his own host has to be included there. Bare IP addresses are always rejected.

The second, `external-timeout-secs`, sets the per-plugin timeout for cloning and validating, with a default of 120 seconds, and he can raise it for the slow plugin. The third, `npm-registry`, is optional and empty by default, and it points the action to an internal npm mirror.